A technician who sees a ranked list of probable causes is already reaching for tools, so news of a defeated guard or a stored energy hazard has to come ahead of anything that sends them to the machine, not underneath it. That reasoning underlies the single non-negotiable ordering rule in `breakdown-diagnosis`, a skill in Anthropic's Claude for Manufacturing plugin. It tells Claude never to let a diagnostic suggestion precede a safety flag, and it treats this ordering as a done-when condition.